**Q: What goes in the body when I update a Claude Tag Bundle's repos? Do I just send the new ones? And does capitalization matter?**

Sending only the new ones would replace the list with just those. The Claude API's beta Update Bundle Repositories endpoint accepts two optional parameters, and each is the complete list:

- `repositories` covers write access, written in the same forms a read of the Bundle's repositories returns.
- `read_only_repositories` covers read-only access, and every entry you add must look like `owner/repo`.

```json
{
  "read_only_repositories": ["acme/docs"],
  "repositories": ["acme/api", "acme-labs/*"]
}
```

Letter case makes no difference in either list, and neither does the order of entries.